**How to limit spend when using server-side fallback**

Server-side fallback, a beta Claude Platform feature enabled with the `server-side-fallback-2026-07-01` header, retries a refused request on a different model. The request's `fallbacks` field configures it, and four choices about that field influence the bill.

**1. Send `fallbacks` on every later turn.** Once a conversation has fallen back, keep the field in follow-up requests. Sticky routing then bypasses the first model, which would probably decline again, and a skipped attempt is not billed.

**2. List the fallback models by name.** With an explicit list, you know before sending which models' prices might apply. The cost of that certainty is maintenance: updating the list becomes your job.

**3. Bound what a fallback model writes.** An entry in `fallbacks` accepts `max_tokens` and `output_config.effort`. Setting either one on an entry limits that model's output, and so caps that attempt.

**4. Choose the speed per entry.** Any attempt running in fast mode is charged under Fast mode pricing. To have a fallback attempt run at standard speed and standard prices, give its entry a `speed` of `null`.

Steps 3 and 4 are settings on individual entries, so they can be decided model by model. A team might cap the output of one listed model and set `speed` to `null` on another.

Fallback credit is a separate saving that needs no step from you, because the API applies it on its own. It can be zero, and a turn served by sticky routing receives none. On such a turn, the saving comes from skipping the first model.